**Telling Claude when an MCP server's task is done**

An MCP server can run a task in the background, and it is useful for Claude to hear when that task completes. The feature that delivers this notice is background MCP tasks. On January 6, 2027, Claude Code 2.1.361 extended it to sessions started with `claude remote-control`.